A mobile bike mechanic works from a spare room, drives a van to jobs and saves for retirement. Looking at a sample quarterly tax estimate, he asks whether any of that was counted. In the example summary from tax-season-organizer, a skill in Anthropic's Small Business plugin, none of it was.

The summary ends with a list headed "Assumptions — review with your accountant". Three entries describe what was assumed: the 22% federal bracket, the sole proprietor structure and the Q1 × 4 annualization, which multiplies first-quarter profit by 4. Other entries describe what was left out, including:

```
- State taxes: not included
- Retirement contributions, home office, vehicle: not applied
```

The example's USD 49,097 annual liability therefore reflects none of these items. The mechanic can take the list to his accountant and go through each entry against his own situation.